A restaurant-inventory company decides its ordering agent has too much network freedom and tightens the rules on Friday afternoon. Three long supplier-comparison jobs are already underway. The engineer assumes the stricter rules now cover them as well.

They do not. In Claude Managed Agents, these rules live in an environment, the reusable configuration template for the agent's containers. An environment is updated with:

```
POST /v1/environments/{id}
```

Changes apply only to new containers. Existing sessions keep their original config, so the three jobs that began under `unrestricted` networking (full egress except for a general safety blocklist) carry on that way even after the environment switches to `limited`, which denies by default.

For work that has to run under the tighter policy, the engineer should start new sessions after the update, since their new containers use the updated config.